`"omitted"` is a value of the thinking `display` setting in the Claude API. With it, the API sends no thinking text ahead of a streamed answer, so the answer can start sooner. The speed benefit applies to streaming. The price stays the same, because the full thinking that Claude does before answering is billed with any `display` value.